A 20% market drop, a recession, and rising rates are three situations that a financial advisor might test a portfolio against in Claude. Prompts about each are suggested in the marketplace listing of a connector that runs stress tests on historical or hypothetical scenarios and identifies the positions behind the result. The connector in question is BlackRock Advisor Center.